A studio making a text adventure game in Java wants to try a Claude capability that hasn't reached general release. The developer keeps searching the ordinary `client.messages()` code for a switch to turn it on and finds nothing.

Capabilities at this stage are beta features of the Claude API. They are made available before general release to gather early feedback and test new functionality. In the Anthropic Java SDK, using one takes two steps. First, go through the `beta()` method on the client, which gives access to most beta API features, as in `client.beta().messages().create(...)`. Second, enable the particular feature by adding its beta header with `.addBeta()` while building the message parameters.

Context editing is one example, enabled with `.addBeta(AnthropicBeta.CONTEXT_MANAGEMENT_2025_06_27)`. The studio would pass the header for the feature it wants. The Features overview lists the availability of all of Claude's capabilities and tools.